**`E2E_REPLY_DIR`**

`E2E_REPLY_DIR` is the environment variable naming the directory where the end-to-end capture Stop hook writes Claude's final replies during tests of a Claude Code self-hosted environment (public beta, Team and Enterprise plans). Export it to the runner process wherever the runner is started, such as the systemd unit, the pod spec, or the CI step. The test script that reads the replies requires it as well. When the variable is unset, or the directory doesn't exist, the hook is a no-op.